Prompt injection does not give a Claude Managed Agents (beta) agent the ability to read a vaulted credential from its sandbox. Vault secrets are never placed there; Anthropic-side proxies add them once the request is outside, so code the agent writes has nothing to read. One exception remains. Responses return to the sandbox unredacted, so a service that sends the secret back, such as an endpoint that echoes request headers, exposes it. Allow only hosts you trust.